**Q: To ship an updated build, do I POST the files to the plugin's own URL? A teammate's personal plugin also needs updating.**

Use the versions endpoint of the Claude Enterprise Plugins API:

```
POST /v1/organizations/plugins/{plugin_id}/versions
```

Posting to `/v1/organizations/plugins/{plugin_id}` only changes which existing version is served and does not create one. The versions request needs an Enterprise Admin API key with the `write:plugins` scope. Its body takes `files[]` and `release_notes`, the same fields used when creating a plugin, and the response is the new version.

Two conditions apply to the target: the organization must own the plugin, and the plugin must be in a `manual` marketplace. Your teammate's plugin fails the first one, since a version upload to a member-owned plugin returns `403`.